Does Claude API usage get a pass from an organization's limits when it is funded by the credits included with a Claude Max, Ultra, or Team plan? It doesn't. Those credits leave the mechanics of rate limits and spend limits unchanged. A Team organization that spends $300 USD of its pooled credits has used $300 USD of room under its monthly spend cap.